A market-research platform draws a progress bar for a lead agent, three survey-analysis helpers and an advisor it consults. The advisor's segment fills in, while the three helpers appear to run forever even though their results arrived.

The bar advances on `session.thread_terminated`, a Claude Managed Agents webhook (beta), and the two kinds of thread behave differently. In a multiagent session, a subagent that finishes its work goes `idle`, not `terminated`. An advisor thread does terminate once its consultation completes, which explains the one filled segment.

For the helpers, subscribe to `session.thread_idled`, the webhook for an agent in a multiagent interaction that is waiting for input. Keep `session.thread_terminated` for the advisor and for child threads that were archived or exhausted their retries, since a terminated helper is no sign of finished work.